Two IDs can appear in one assistant turn when Claude uses the Claude API's tool search tool, for example `srvtoolu_01ABC123` for the search and `toolu_01XYZ789` for the call to a discovered tool. Only the second needs a reply from the application. Replying to the `srvtoolu_...` ID gets the request rejected, as that search was already run server-side. The application runs the discovered tool and returns its output in a user message as a `tool_result`.